**A customer gave our app a $500 cap, yet their organization's Monthly spend limit is $300. Is that setup even valid?**

It's valid. These are two separate settings in Linked billing, which is in beta on Claude Platform. Your app's spend cap is a US dollar amount that limits what your app can bill that customer each month. The approval page calls it a monthly spend limit, which is why people mix the two up.

The organization's **Monthly spend limit** is set under Spend limits and covers all of the organization's usage, not only what your app bills. Your app's cap is allowed to be higher than that limit. Either one can cause requests that you bill to the customer to be refused.